A team that upgrades its Terraform tooling for Anthropic resources cannot count on every existing configuration continuing to work untouched. Changes that break compatibility are a normal possibility at this stage. The reason is maturity: the Anthropic Terraform provider, published under the source address `anthropics/anthropic`, is still a beta release, and anyone adopting it should anticipate such changes.